**`recording.completed`, `user.created` and `user.updated`**

`recording.completed`, `user.created` and `user.updated` are the three non-meeting events in the list of common Zoom events kept by the `setup-zoom-websockets` skill, part of the Zoom plugin for Claude. The first, `recording.completed`, means a cloud recording is ready. The second, `user.created`, indicates that a new user was added, and `user.updated` indicates that user details changed.